Each item in a Claude message batch carries its own choice about thinking blocks that fail the prefix check, the test that content before a block is unchanged. An item can ask for invalid blocks to be dropped, or ask to resolve as `errored`. The choice is written in a `block_binding` object, part of the `thinking-binding-controls-2026-08-01` beta, and that object goes inside the item's `params.thinking`:

```json
{
  "params": {
    "thinking": {
      "type": "adaptive",
      "block_binding": {
        "prefix_mismatch_behavior": "drop_block"
      }
    }
  }
}
```

Read from the top of the Message Batches item, the field is `params.thinking.block_binding.prefix_mismatch_behavior`.